Method, URL, headers: a low-code workflow tool presents three empty fields to a developer at a wedding-planning app who wants a list of recent events from the company's Claude organization.

The Compliance API Activity Feed supplies that list. The method is GET and the URL is `https://api.anthropic.com/v1/compliance/activities`. The key goes in the `x-api-key` header, accompanied by `anthropic-version: 2026-10-21`. Either a Compliance Access Key or an Admin API key works, provided that it carries the `read:compliance_activities` scope, and the Compliance API must be enabled for the organization. The same request in cURL confirms the values before they go into the tool:

```bash
curl --fail-with-body -sS -G \
  "https://api.anthropic.com/v1/compliance/activities" \
  -H "x-api-key: $ANTHROPIC_COMPLIANCE_ACCESS_KEY" \
  -H "anthropic-version: 2026-10-21" \
  --data-urlencode "created_at.gte=2026-04-20T07:00:00Z" \
  --data-urlencode "created_at.lt=2026-04-20T08:00:00Z"
```

The two `created_at` parameters restrict the results to one hour.